Priya leads engineering at a logistics startup, where coding agents now write a large share of new features. Her worry is simple: the team merges code faster than anyone can confirm that it is sound, and she wants a tool built for that gap.

CodeRabbit is one product aimed at it. It is a code review platform powered by Claude, and it is listed in the Claude Marketplace. The listing calls it "the collaborative AI platform for software engineering teams that need to understand, validate, and trust AI-generated code at scale." The stated purpose is to turn AI-generated code into production-ready software. For Priya, those three verbs match her three problems: knowing what the agents wrote, checking that it works, and being able to rely on it across many changes.